**Briefing for a project planner: items that a client swap doesn't cover**

Changing the SDK client is the visible part of adopting Claude Models on Google Cloud (Anthropic managed), the Anthropic-operated Claude API billed through Google Cloud Marketplace. The items below need an owner before dates are promised.

**A fresh organization.** Setup produces a new Anthropic organization alongside any that the company already has. Workspaces and Claude Console settings start over. Files, skills, batches and Managed Agents resources remain where they were created, in the old organization.

**Arrangements tied to the old organization.** If the company has a Zero Data Retention arrangement, it doesn't transfer. If a product relies on a beta open only to selected organizations, the new organization must have that access in its own right.

**Worker engineering.** Teams that self-host Managed Agents workers should budget development time, because on this platform they write the workers. Neither the pre-built workers nor the environment-key steps for self-hosted sandboxes on other platforms can be used.

**Data location, for workloads coming from Vertex AI.** A workload pinned to a regional or multi-region Vertex AI endpoint finds no match, as the location here remains `global`. Its data-location needs should be examined ahead of the move. US-only inference is available by setting `inference_geo: "us"`, and the setting goes on each request.

**The budget line for that option.** US-only inference is charged with a 1.1x multiplier, which matches the Claude API's multiplier for it.